# Questions admins ask about Atlassian credentials in Claude Tag

**When does a new Jira & Confluence connector become active?**
It becomes active immediately if it is the first credential for that service added from the **Claude's connectors** tab. Saving it switches it on across all workspaces and channels, so the time to consider narrower reach is before the save.

**Does the Atlassian gateway setup behave the same way?**
No. The gateway setup, for organizations that require API tokens with scopes, lives in a new bundle, and a new bundle applies nowhere until it has places.

**How is that bundle created?**
Open **Organization settings > Claude Tag > Bundles**, click **Add**, give the bundle a name such as `Atlassian gateway`, and click **Create**. The bundle's page opens. The gateway connector is a custom connector, so under **What's in it** click **Add**, select **Connector**, and select **Custom connector**.

**How does a workspace or channel get access to the bundle?**
A place is a workspace or channel where a bundle applies. In the **Where it applies** area, click **Add place**, make a choice under **Where**, and click **Add**. The places are saved when you click **Save changes**.

**How long does an Atlassian API token last?**
It lasts one year at most, because Atlassian API tokens expire. Plan ahead to generate a replacement and rotate the connector's credential while the old token is still valid.

**Do existing threads notice a new connector?**
New threads pick it up on their own. In a thread that already exists, ask Claude to use the service by name.